**Q: How does EvenUp keep its AI costs under control at scale?**

EvenUp, which uses Claude models in its platform for personal injury law firms, tracks the cost of every task. That per-task tracking lets the team trace a cost spike to its source within a day. Emre Yamangil, Principal Machine Learning Engineer at EvenUp, described affordability at volume as the real difficulty: "Getting one case right is easy. Getting the hundred-thousandth case right at a cost a firm can actually afford is the hard part." He added, "Cost is something you engineer."